**Q: After I pushed a new Claude apps gateway policy, developers started seeing a security prompt in Claude Code. I'm the admin, so why is it asking them?**

Claude apps gateway policy settings arrive over the network, so the Claude Code CLI shows each developer a security approval dialog before applying sensitive ones. Triggers include:

* `hooks`
* `env` variables that need approval, such as proxy and base-URL variables and the `OTEL_EXPORTER_OTLP_ENDPOINT` value that the gateway's telemetry settings push
* shell-execution settings such as `apiKeyHelper` and `statusLine`
* the sandbox binary settings `sandbox.bwrapPath`, `sandbox.socatPath`, and `sandbox.ripgrep`
* sandbox settings that intercept traffic, inject credentials, or weaken isolation, such as `sandbox.network.tlsTerminate` and the proxy port settings

If a developer declines, Claude Code exits that session instead of applying the policy. Non-interactive runs such as `claude -p` can't show the dialog; they apply the settings for that run only.